**Q: I assumed any public Git URL would work as a plugin source when syncing our marketplace to claude.ai. Isn't public good enough?**

Being public isn't enough; the host counts too. On a Team or Enterprise plan, a plugin source that doesn't qualify as an allowed private source must be a public repository on github.com, gitlab.com, or bitbucket.org. Organization sync fetches those without credentials.

The allowed private sources are, under their own conditions, a github.com source sharing the marketplace repository's owner, a source on your GitHub Enterprise host with the GitHub Enterprise App installed, or a `url` or `git-subdir` source on the marketplace's GitLab host. Organization sync rejects plugin sources on any host these rules don't cover, so a public repository hosted somewhere else won't be accepted.